User message text and the description of a `user.define_outcome` event are both accepted URL sources for `web_fetch` in Claude Managed Agents (beta). End-user text that you relay in a user message counts too. The scheme is not always needed: a URL can count when written without `https://`, as `example.com/docs` is. Links that display words in place of their address, such as "Contact support", are less dependable, because `web_fetch` cannot always open them.